An engineer inherits a Kubernetes cluster that hosts recruiting-assistant agents on self-hosted Claude Managed Agents. An upgrade is due, and the engineer isn't sure what the server's Deployment is called.

A label lookup finds the name. Store it in `$server`:

```bash
server=$(kubectl -n cma-server get deployment -l anthropic.com/role=server -o jsonpath='{.items[*].metadata.name}')
echo "$server"
```

If the output is empty, check that `kubectl` points to the right cluster.

The servers are the last thing to stop. Before them, sessions finish, sessions on any workers outside the sandbox chart are stopped gracefully, and the dispatcher (which manages sandboxes) and sandbox pods end. Then scale the servers to zero and wait up to 90 seconds for their pods to be deleted:

```bash
kubectl -n cma-server scale deployment/$server --replicas=0
kubectl -n cma-server wait --for=delete pod -l anthropic.com/role=server --timeout=90s
```